**Can I give `DocumentBlockParam::from_file_id` my local filename, like `"report.pdf"`, and have Claude read it?**

No, that constructor takes the ID of a file you have uploaded. With the Anthropic Rust SDK (in beta), sending a PDF from disk takes three steps: build an `Upload`, upload it, and use the returned ID in a document block.

```rust
let upload = Upload::from_path("report.pdf")
    .await?
    .content_type("application/pdf");
let file = client.files().upload(upload).await?;
let document = DocumentBlockParam::from_file_id(&file.id);
```

The `document` value is what you use in your message to Claude. When the content is already in memory, replace only the first step and keep the other two:

```rust
let upload = Upload::from_bytes("Crabs walk sideways.", "notes.txt").content_type("text/plain");
```